Subtitlers at a translation bureau rely on an agent that keeps a shared glossary. One session adds a term that a parallel session cannot find yet, and later an edit to an entry is replaced by a different wording. The bureau runs Claude Managed Agents on a `self_hosted` environment, with the glossary in a memory store (public beta), a set of text files that persists across sessions.

Both symptoms fit how self-hosted sandboxes work. They hold a synced local copy of the store, not a live mount. An agent's write becomes visible to other sessions only after a sync, which the SDK's `EnvironmentWorker` runs on an interval. When the local copy and the store conflict, the store's version wins.

Self-hosted environments on Claude Platform on AWS or Claude Models on Google Cloud (Anthropic managed) don't offer memory stores.